The Safety Cases API lets an organization list, read and respond to the Safety Cases that Anthropic sends, and it is in beta on every model. Its support covers the Messages API, with beta status for all models, on three platforms: the Claude API, Claude Platform on AWS, and Claude Models on Google Cloud (Anthropic managed).